**When the usage-credits row appears in Claude Code's `/usage`**

The usage-credits row in `/usage` reports usage-credit spend for the current month. For a user with a spend limit, it appears as soon as usage credits are on and reads 0% until the first credits are spent. Claude Code versions before v2.1.236 differed in two ways: the row existed only on Pro, Max, and Ultra plans, and a row with a spend limit stayed hidden until something had been spent.